Rewriting status-number checks as type-name checks for the Claude API requires the right pairing for two neighboring codes. A test for 402, the billing or payment failure, becomes a test for `"billing_error"`. A test for 403, where the credential lacks permission for the request, becomes a test for `"permission_error"`. Both remain non-retryable failures under either label, and the names come from the SDK error's `.type` property or its Java and Go method equivalents.